**Does Claude's cost analytics endpoint take only one `group_by[]`? I need model and charge type together.**

Repeat the parameter. The dollar profile in the Usage and Cost Analytics API groups `GET /v1/organizations/analytics/cost` three ways at once, over the same range as your usage read:

```
GET /v1/organizations/analytics/cost
    ?group_by[]=model
    &group_by[]=cost_type
    &group_by[]=token_type
    &starting_at=<UTC midnight>
    &ending_at=<UTC midnight>
```

Spend is the sum of `amount` across the rows you care about. Those values are in cents, so a sum of 25000 means $250. Keeping `starting_at` and `ending_at` identical to the `/usage` request lets you line the money up with the token counts.